Before any interface code gets written, four questions can fix a design direction. What problem does the interface solve, and who uses it? What tone should it take? Which technical requirements apply, such as framework, performance and accessibility? What is the one thing someone will remember about it? These correspond to purpose, tone, constraints and differentiation, and Claude is told to work through them and commit to a bold aesthetic direction by frontend-design, a skill (custom instructions for Claude) that Anthropic showed as an example in its November 19, 2025 article on how to create Skills.